**Keeping a long reference document out of every request**

An agent on the Claude API that embeds a long document in its system prompt sends that document with every call, even when the task never touches it. An ~11K-token underwriting manual is a typical case. To reduce those input tokens, take the document out of the prompt and let Claude fetch just the part it needs through a tool you define, accepting one tool turn whenever the material is required. The system prompt then only needs to say that the tool exists for looking up specific rules. For the underwriting manual, such a lookup tool can be called `read_manual`.